Sessions of Claude Managed Agents (beta) that a workspace key or a deployment started can't be traced through `api_key_id` or `account_id` in the legacy Usage and Cost API's usage report, since both fields come back `null` for them. Their usage is instead reported under a service account that Anthropic manages, with an ID beginning `svac_`. To see that ID, group the report by `service_account_id`.